The `request-id` response header decides how Claude Desktop on an LLM gateway handles a `500` or `502` on a request that asks for the model provider's Auto mode review. With the header present, the session treats the response as the provider's own error and doesn't resend the request without the review. Errors such as `401`, `404` and `413`, which aren't among those that let Claude Code's built-in safety check take over, get no resend either. When each review request gets one of these errors, every Auto mode turn fails.